CMEK timing on Claude Platform involves two delays, one at attachment and one at revocation. A customer-managed key (CMEK) is your own key that Anthropic uses to encrypt a workspace's data. When it is attached to a workspace that already serves traffic, it can take up to a day to take effect, so attach it before traffic starts. After the key has taken effect, revoking or disabling it makes requests to the workspace start failing, and that can happen up to an hour after the action.